**Why a streaming call in C# waits past `message_stop`**

Code that uses the Anthropic C# SDK may see a `message_stop` event arrive without the call returning at that point. In version 12.56.0 and later, the end of the response body is what triggers the return. The two affected methods are `CollectAsync` and `Aggregate()`, and the client change that moved their return point away from `message_stop` was released on 2026-10-14.